A support engineer is helping a colleague whose copy of a demo project tracker loads in the browser but cannot reach its backend. To know what the setup is supposed to be, he reads the API contract in `prompts/canopy/BUILD_PLAN.md`, the plan for Canopy in Anthropic's archived repository anthropics/riv2025-long-horizon-coding-agent-demo.

The contract sets four rules. The frontend gets the API's base URL from the `VITE_API_URL` environment variable, provided at build time, so the value has to be present when the frontend is built. All endpoints return JSON. Errors use standard HTTP status codes. CORS, the mechanism that controls which origins may call the API, allows the CloudFront domain as origin. The first and last rules give him two things to check: the variable's value during the build and the allowed origin.